**Capping the effort on a roofing estimate**

A contractor's app asks Claude to turn measurements and material prices into a bid. Its developer wants a set allowance for the thinking that goes into each bid, and has been writing "keep it brief" in the prompt as a stand-in.

On the Claude API, budget rules belong to extended thinking. They come as part of a larger set of rules, which also covers model support, interleaving, turn structure and caching.

Model support is the first thing to check, since it says whether extended thinking applies to the model that the app calls. If it does, the developer sets the budget according to the extended thinking budget rules. The rules on interleaving and turn structure are read before the request code is changed, because adopting extended thinking for its budget brings the rest of its rules along.